**`send_` inside `stream.each`: confirming a paused tool call (Ruby SDK)**

`client.beta.sessions.events.send_` is called from within the stream loop to answer a Claude Managed Agents (beta) tool call that paused for approval. It posts a `user.tool_confirmation` whose `tool_use_id` is the paused event's `id` and whose `result` is `"allow"` or `"deny"`.

```ruby
client.beta.sessions.events.send_(
  session.id,
  events: [{
    type: "user.tool_confirmation",
    tool_use_id: event.id,
    result: approve(event) ? "allow" : "deny"
  }]
)
```

You write `approve` yourself, either to ask a person or to apply your own rule. Have it deny when the run is unattended, and never let it allow every paused call.